**What Claude Enterprise's US-only inference setting covers**

The US-only inference setting in Claude Enterprise determines where inference runs, meaning where Claude models process requests. When the setting is on, inference runs on US servers across every Claude app. Its scope has three limits. It doesn't control where data is stored, it doesn't control where connectors process that data, and it doesn't apply to the Claude API.